`server-side-fallback-2026-07-01` is the broader of two beta values for the Claude API's `fallbacks` parameter, which re-runs a refused request on another model. It enables the array form, such as `fallbacks: [{ model: "claude-opus-4-8" }]`, and also the scalar form `fallbacks: "default"`. The earlier value, `server-side-fallback-2026-06-01`, covers the array form alone. A request that sends any other `server-side-fallback-*` value gets a 400.